Priya runs playback for a touring theatre company and wants to find out what changed in an update to her Ableton software before the next show. She is unsure whether Claude's add-on for Ableton questions can look through update notes at all.

It can, according to the Claude marketplace listing for the Ableton Knowledge plugin. Version 0.8.1 added the ability to search official release notes for any product. The listing names three other changes in v0.8.1: more accurate knowledge base results with clearer article titles, better answers, and better video tutorial search.

The release notes search is the one that fits Priya's need, since she can ask Claude about an update and have it search those notes. The listing still describes the plugin as experimental and advises verifying important information against official documentation.